**`Claude Code on <host> stopped when its sign-in ended`**

`Claude Code on <host> stopped when its sign-in ended` is a message in a Claude Desktop SSH session. It appears when Claude Code's sign-in on the remote machine expired while Desktop was disconnected and the task stopped. An expired sign-in doesn't always end the task; it can also leave the task waiting until Desktop reconnects. Another reason that a task can stop or wait while Desktop is disconnected is that Claude needs an approval or an answer from you.